**`mnt^ISystem/Volumes/Data/mnt$` and other existing `mnt` lines**

`mnt^ISystem/Volumes/Data/mnt$` is how `cat -et /etc/synthetic.conf` displays the entry required on a Mac for Claude Managed Agents memory stores with a self-hosted worker (beta). `^I` stands for a tab and `$` for the end of the line. Finding it means the entry is in place: append nothing and move on to creating the `/mnt` link. A different line that starts with `mnt` means something else on the Mac defines `/mnt` already, and you should stop.